Spending less than the listed per-million-token rate for Claude is possible in two ways. One cuts prices in half, so Claude Sonnet 5.6 drops from $2 input and $10 output to $1 and $5; this discount applies to Batch API requests. The other charges only a fraction of the base input price, generally 10%, but 5% on Opus 5.6, Opus 5.5, Sonnet 5.6 and Sonnet 5.5, and 2.5% on Fable 5.2 and Fable 5.1. That model-dependent rate is the price of prompt cache reads.